Ten minutes of test execution need not be ten idle minutes for Claude Opus 5.5. In that stretch it can invoke another of your tools, let the user know that the tests are underway, and respond when the user writes again. This is possible on the Messages API when the test call is given several results in place of the single one that an ordinary call waits for. A call handled this way is an async tool call, and select models support it.